**The working indicator in Claude Tag**

In Claude Tag, Claude's presence in Slack, a working indicator appears under a thread, and in a DM it takes the form of an "is thinking…" line. Claude may also add a reaction to your message. Seeing either one with no reply yet usually means Claude is still working on the request. It doesn't usually mean the message was dropped.